A survey-analysis app fetches its agent's report the instant the session goes idle. Now and then the report isn't listed and customers see an error, though the file shows up moments later.

This is expected timing in Claude Managed Agents (beta). Files the agent writes to `/mnt/session/outputs/` reach the Files API list shortly after writing finishes, sometimes a few seconds after the session becomes idle. A missing file calls for listing again after a brief wait. In the Python SDK, with a delay and attempt count the developer chose:

```python
import time

for _ in range(5):
    files = client.beta.files.list(scope_id=session.id, betas=["managed-agents-2026-04-01"])
    if any(f.filename == "report.xlsx" for f in files):
        break
    time.sleep(2)
```

A listed file has finished uploading, so the app can download it by ID right away.